The "Preserved thinking" page, at https://platform.claude.com/docs/en/build-with-claude/preserved-thinking, explains one specific failure on Claude Platform: a 400 error that can follow an edit to earlier conversation turns when thinking blocks are sent back. Thinking blocks are the parts of a response that carry the model's thinking. The topic applies to Claude Sonnet 5.6 (`claude-sonnet-5-6`), where adaptive thinking is always on. Two conditions define the risk: the application returns thinking blocks to the model, and it has altered turns that came before.